At every step of approving a developer's app, the customer can see the app's name and can stop with **Cancel**. The steps cover which Claude organization to link, who pays (the organization, at its own rates, acknowledged with **Continue**), the monthly cap, and a final review of what the app can do, cap included. On the Linked billing approval page, a Claude API beta, the first three are titled **Select an organization**, **How it works**, and **Set a monthly spend limit**. The review ends with **Link and authorize**.